To halt plugin bundles, plugins' local MCP servers and, in Code, the local servers of users and projects, an administrator of Claude Desktop on 3P (third-party) uses one value. It leaves hooks, language servers and org-plugins servers running, and anything that a stopped server used to check may now pass. Delivered through an MDM (device management) profile, it additionally restricts local entries of `managedMcpServers` to those from that profile. Absent `parentSettingsBehavior: merge`, Claude Code managed settings usually prevail. The value is `false`, on the key `isLocalDevMcpEnabled`.